A doctoral student discusses chapter edits with Claude in Word on the library desktop all afternoon. At home he opens the same thesis on his laptop and finds none of those chats. The next day he reinstalls the add-in on the library machine, hoping to wipe the old conversations, but they are still there.

Both results follow from how Claude for Word keeps chat history. The add-in stores it locally in the browser using IndexedDB, a storage area inside the browser, and does not sync it across devices. The laptop therefore never received the desktop's conversations.

Reinstalling the add-in does not remove the history, and neither does switching between Claude add-ins. To get rid of it, he should clear it from Settings in the add-in, which he can do at any time. With a Claude account connected directly to Anthropic, clearing removes only the browser copy, not what Anthropic keeps.